`display_name` is the label on a `model_group` in the Claude Rate Limits API, and it doesn't necessarily name every model that the entry covers. In the documented example, a group labeled "Claude Opus 5.5" holds two model IDs, so Claude Opus 5.5 and Claude Opus 5.6 count against one shared set of limits. The entry's `models` list is the field that shows actual membership.

```json
{
  "group": {
    "type": "model_group",
    "id": "rlg_01Hq7YkP3mZ9dTwRx4cVbN2s",
    "display_name": "Claude Opus 5.5"
  },
  "models": ["claude-opus-5-5", "claude-opus-5-6"]
}
```